**If my Claude Desktop session starts on an `eu.` Bedrock profile, will its sub-agents always stay on `eu.` too?**

Without an `inferenceModels` list, they might not. In Claude Desktop on 3P with Amazon Bedrock, the prefix is the leading part of an inference-profile ID, such as `us.`, `eu.` or `global.`. A sub-agent can ask for a model by a tier alias such as `opus`. When your account lists no profile with the session's prefix for that model, the sub-agent uses another profile for the model, so the prefix changes.

An administrator can prevent this by setting `inferenceModels` to IDs with one prefix only. A sub-agent then uses a listed ID or the session's own model.